A personal settings change that shows `null` for both the old and the new value may involve a member on an unverified email domain. The Compliance API Activity Feed substitutes placeholders in account-level activities recorded for such members: every `previous_value` and `current_value` in `claude_user_settings_updated` comes back `null`, the client address reads `0.0.0.0` in `ip_address`, and `user_agent` reads `UNKNOWN`. Most of the real details return after domain verification, though a parent organization that requires SSO then requires it on that domain as well.